**How to Work with a Supabase Backend from Claude Code**

The Supabase plugin for Claude Code gives Claude a direct connection to your Supabase backend and provides over 20 tools for managing that infrastructure in ordinary conversation. Using it takes two steps.

**Step 1: Connect your Supabase account.** This comes first. Once the account is connected, you can interact with your projects.

**Step 2: Describe the task in natural language.** The plugin's listing in the Claude plugin marketplace suggests five prompts to try, and each one corresponds to one of the plugin's key features:

1. For project creation and management, a starting point is "List all my Supabase projects".
2. For SQL query execution, try "Run a SQL query to get all users created this month".
3. To produce TypeScript types from your schema, ask "Generate TypeScript types for my database schema".
4. For log retrieval while debugging, use "Show me the logs for my Edge Functions".
5. For table design with migration tracking, try "Create a new migration to add an email column to the users table".

None of these prompts names a tool or contains SQL; each states the desired result in plain English.

Edge Function deployment is also among the plugin's key features, although none of the five sample prompts deploys a function. The one sample that mentions Edge Functions asks for their logs.